After several weeks of review, a marine salvage firm finally heard yes from Anthropic. The developer behind its dive-report drafting tool is about to tell the operations team that the new program is live and that nothing remains to be done.

That announcement would be early. Enterprise Frontier Safeguards (EFS), which is in beta, can be turned on only by companies that Anthropic approves, but approval does no more than make the company eligible. EFS stays off until two further things happen: the firm accepts the EFS terms, and it sets up a workspace. This holds on Claude Platform, Claude Platform on AWS, and Claude Models on Google Cloud (Anthropic managed). On Claude Platform, the work starts in the Verification Portal, Anthropic's site for applying to programs, and the company can't undo accepting the terms itself.